When a basic Retrieval Augmented Generation (RAG) pipeline with Claude is working and the goal is to make it perform better, Anthropic's Claude Cookbook RAG guide from July 2, 2024 offers two advanced techniques to implement. The first one it introduces is summary indexing. The second, applied together with the first, is re-ranking, which the guide carries out with Claude.